Surf-school instructors liked the break-by-break advice their forecasting assistant gave in spring. The developer fetches the advice note by its ID, hoping for some option that returns the spring text, and receives this week's wording every time.

That is how `memories.retrieve` works in Claude Managed Agents memory stores (public beta): it always returns the current head, meaning the latest state of the memory, so it cannot show an earlier one. History comes from the version endpoints. Every mutation creates an immutable memory version (`memver_...`), and versions accumulate for the lifetime of the parent memory. Using the Python SDK, list the note's versions, choose the ID, then fetch that version:

```python
for v in client.beta.memory_stores.memory_versions.list(store.id, memory_id=mem.id):
    print(f"{v.id}: {v.operation}")

version = client.beta.memory_stores.memory_versions.retrieve(
    version_id, memory_store_id=store.id
)
print(version.content)
```